**Q: Am I right that business users can change an Athena Intelligence workflow themselves, without calling a developer?**

Yes. Anthropic's case study on Athena Intelligence says workflows are configured with natural language system prompts, meaning instructions written in ordinary language, so business users can set them up and adjust them without developers. This configuration approach takes the place of custom model training. It also affects how quickly a deployment spreads through an organization: the case study reports that after the initial deployment, Athena onboards new departments in hours. Claude is the core intelligence layer across every major Athena workflow.